**Narrowing a report to one cost code**

*Our projects carry a `team` tag. How do I ask the Usage and Cost Analytics API for just the usage tagged `payments`?*

Add a project tag filter to the query string. Use your own key and value, and leave `claude_project` exactly as written:

```
tags[claude_project][team][]=payments
```

The report then contains only usage that has `payments` as its value for `team`. Reporting by project tag is in beta under the header `analytics-usage-cost-2026-08-24`.

Both `team` and `payments` are now part of the URL, so they can appear in request logs. Switching to the SDK or the `ant` CLI doesn't change that, because those tools build the same URL forms from their parameters.